For every plugin in its catalog, an architecture firm's reporting script makes a second request to learn what staff actually run, and the job has grown slow. In the Claude Enterprise Plugins API, that extra lookup is unnecessary for the live version. A plugin object represents a plugin in one of the organization's marketplaces or in a member's personal marketplace. Six of its fields, `display_name`, `description`, `manifest_version`, `content_scan`, `components`, and `reach`, describe the served version, meaning the version members are given. Listing plugins with `GET /v1/organizations/plugins` therefore already shows what members are being served. The call needs an Enterprise Admin API key with the `read:plugins` scope. Those six fields say nothing about a newer version that is stored but not served. To inspect one, list the plugin's versions when `latest_version_id` differs from `served_version_id`.